**Q: I'm reviewing the tool surface of the Jetpost plugin for Claude. Which tool names deal with notes, comments or activity?**

Eight of the tools on Jetpost's Claude marketplace listing have names that refer to notes, comments, activity or changes:

```
create_note
get_note
edit_note
append_to_note
mark_notes
add_comment
list_activity
list_changes
```

Five of them name notes, `add_comment` names comments, and the two `list_` tools name activity and changes. Notes are the items that Jetpost users send, email and edit together. The listing gives these tools by name only. One further tool, `get_note_components`, mentions notes too, but it sits more naturally with the component tools.